**Worked example: reading and trimming the tags of a `chan_` project**

An administrator in a Claude Enterprise organization wants to drop the `team` label from one claude.ai project while keeping its cost code. These labels are project tags, each a tag key name with a value, and the Admin API that manages them is in beta for eligible organizations (`ce-project-tags-2026-10-09`).

The project is in the new projects experience, meaning it is a single ongoing conversation in which Claude coordinates related work. A colleague who can open it copies the ID from the claude.ai URL: the text following `/project/`, stopping at any question mark. It begins with `chan_` and is passed exactly where a classic project's `claude_proj_` ID would be.

The project happens to be private. That is no obstacle, because an Enterprise Admin API key reads and sets tags on private projects too, which is more reach than a person has. The key needs `read:project_tags` and `write:project_tags`.

```python
client = anthropic.Anthropic()

def drop_team(project_id):
    current = client.beta.organization.apps.projects.tags.retrieve(project_id)
    print(current.tags)

    remaining = client.beta.organization.apps.projects.tags.update(
        project_id, tags={"team": None}
    )
    print(remaining.tags)
```

In this Python function, the first print shows the starting state, here `cost_code` as `CC-4410` and `team` as `research`. An untagged project would have printed `{}`. Setting `team` to `None`, which is `null` in JSON, removes it, and the second print lists only `cost_code`.

Before running it, the administrator confirms that neither the `team` key nor the `research` value is archived. If either were, the tag could not be restored after removal.